**Q: I assumed the runners in a Claude Code self-hosted environment only need the secret when they first register. So revoking the old key shouldn't touch the ones already running, right?**

Revocation does affect them. A runner is the process you deploy to execute cloud sessions, and it polls for work after registering. Any runner that started with the revoked environment secret fails its next authenticated poll and exits, and its log contains `poll auth failed`. To bring those runners back, start them again with the new secret, or let your orchestrator restart them. The recommended order for a rotation is to roll the new secret out first and have an Owner revoke the old one afterwards. This applies to self-hosted environments, which are in public beta for Team and Enterprise plans.